**Should a first test of Claude Fable 5.1 start at `max` effort and work down, or at `low` and work up?**

Neither: begin at `high`, which is the default effort level. Effort is the primary control for trading off intelligence, latency, and cost on Claude Fable 5.1. Once you have results at `high`, run `low`, `medium`, `xhigh`, and `max` against your own evals and compare. Teams that did this exercise on Claude Fable 5 should repeat it, because an effort level's name doesn't correspond to the same amount of thinking across models. A level chosen for Claude Fable 5 therefore needs retesting on Claude Fable 5.1.